**Agent view sessions are local**

Background sessions managed in Claude Code's agent view are local, meaning they run on your own machine. They are preserved across sleep, but they stop if the machine shuts down. Agent view, opened with `claude agents`, is in research preview, and this is one of its limitations. To see the affected sessions once the machine is back on, run `claude agents` in your shell.